**Questions and answers: how v0, Opus 4.5 and Guillermo Rauch connect at Code with Claude**

**Which model release was v0 ready for on day one?**
Opus 4.5. The description of a Code with Claude session featuring Vercel says that v0 was ready on day one when that model landed.

**Was that readiness a matter of good fortune?**
According to the same description, it was not. The wording is "not by luck, but by design," which credits v0's first-day readiness for Opus 4.5 to deliberate preparation.

**Which session makes this claim?**
It introduces "Architecting for model step-changes," a Code with Claude session held as a fireside conversation. A recording is offered on the session's claude.com page.

**Who took part in the fireside?**
Two people are named. Angela Jiang came from Anthropic, and Guillermo Rauch came from Vercel.

**What did they set out to discuss?**
Their theme was the way Vercel architects for step-changes in models, with v0's readiness for Opus 4.5 as the opening example.

**Was the conversation limited to Vercel's successes?**
No. Its stated scope took in Vercel's bets of both kinds, those that paid off and those that didn't.

**Did it go beyond architecture?**
A further topic was organizational. Rauch and Jiang were also to look at what it is actually like, inside a frontier platform team, to become an "agent-pilled company," a phrase that the session description puts in quotation marks.